A solo developer building a homework helper has a personal key scoped to her whole organization. Terraform can't create her Claude Managed Agents resources with it.

On the Claude API, a personal or service account key scoped to the organization can't manage Managed Agents resources through the Anthropic Terraform provider, unless the provider block sets `workspace_id`. Adding that argument lifts the limit, and the key then acts in the named workspace:

```hcl
provider "anthropic" {
  organization_id = "00000000-0000-0000-0000-000000000000"
  workspace_id    = "wrkspc_00000000000000000000000"
}
```

If the key can't use that workspace, the provider stops with an error.

Other limits remain. Such a key can't manage service accounts, workspace service accounts or federation resources. It can manage workspaces only when its user or service account has the admin organization role.